Five tools, five integrations: that was the estimate for a cosmetics brand's knowledge base. Engineers use Claude Code, formulators use Claude Science, finance uses Claude for Microsoft 365, marketing uses the Claude add-ins for Google Docs, Google Sheets and Google Slides, and buyers use Claude in Chrome. The developer wants those working sessions in one place.

The estimate shrinks to one. In the Compliance API, transcripts from all of these products come from the local session endpoints, which cover sessions on users' machines. Cowork sessions on users' machines arrive the same way.

One condition decides what is captured: users must be signed in with their Claude Enterprise account while they work. The endpoints serve Claude Enterprise data only and require a Compliance Access Key carrying the relevant scope. Calls to them count only against the shared limit of 600 requests per minute for each parent organization.